Dictation in Claude Desktop on Linux (beta) works inside chats, but the "Dictate a new chat message" shortcut isn't available on that platform. For speaking text outside of Claude, there is quick write (beta), which lets a user dictate in almost any app. On Linux, quick write dictation is offered on X11, and it covers the Free, Pro, Max, and Ultra plans.